Suppose an owner of a Claude Enterprise organization loses their own laptop. The **Sign out everywhere** action on the Members page of claude.ai organization settings won't work on their own account, so they end their sessions from their claude.ai account settings. For other members' lost or stolen devices, that action is the owner's fallback when no key exists. The Admin API route, the beta sign-out endpoint, depends on a key created in advance with `write:members` and `read:members`.